# Design Note: Matching Claude Code's MCP Version During Tests

**Context.** Our room booking MCP server is written in Python and will be connected to Claude Code. We call every tool ourselves in the MCP Inspector, the MCP testing tool, before making that connection. A test through Claude Code combines Claude's choice of tool and inputs with the server's work, which makes a wrong answer slow to trace. In the Inspector we choose the tool and inputs and receive the same result Claude would get, so a wrong result points to the server.

**Problem.** Taking Claude's place fully means connecting to the server the way Claude Code connects, and the two don't always use the same version of MCP. Each MCP version is named by a date.

| Client | MCP version |
|---|---|
| Recent releases of Claude Code | Ask each server for 2026-07-28 and use it if the server supports it |
| MCP Inspector, by default | 2025-11-25, the version before 2026-07-28 |

A default Inspector session therefore tests 2025-11-25, while a recent Claude Code release would use 2026-07-28 with a server that supports it.

**Decision.** We run the tests again with the 2026-07-28 version. The Inspector's name for that version is "modern", and the flag `--protocol-era modern` selects it:

```bash
npx @modelcontextprotocol/inspector --protocol-era modern python path/to/server.py
```

The flag also works in the Inspector's command-line mode, where it is placed after `--cli`.

**Outcome.** The room booking server returns the same results with both versions.